Priya, a graduate student writing about how open-source projects handle leadership change, finds a Model Context Protocol (MCP) proposal and wants to cite it without presenting it as today's rulebook.

The document is SEP-2085, "Governance Succession and Amendment Procedures". It is a Process-type SEP, created on 2025-12-05, with David Soria Parra (@dsp-ant) listed as both author and sponsor. It was submitted as PR #2085 in the modelcontextprotocol repository on GitHub.

Its status is Final, which means it is kept as a historical record of the design as accepted. Changes made to the protocol after finalization do not appear in it. Priya can cite SEP-2085 for what was accepted and why, but for authoritative requirements she should check the current MCP specification and its changelog.